No grace period follows revocation on a Claude Enterprise MCP tunnel. Installs that still rely on the revoked certificate authority (CA) fail requests right away, and recovery takes either an Owner adding the CA back or a replacement of it. Run the tool-call test through the tunnel first and confirm that it passes. Only then give the old CA's recorded fingerprint to an Owner, who finds the matching entry and revokes it under **Certificates**.